**Why `response.model` differs from the model requested**

A Python app that asks for `claude-opus-5-5` with `fallbacks` set may print `response.model` and see another ID. That ID belongs to the fallback model that answered under server-side fallback, the Claude Messages API beta. The original attempt is still visible as an entry of type `message`, next to a `fallback_message` entry for the retry. Each of the two has `model`, `input_tokens`, `output_tokens`, `cache_read_input_tokens` and `cache_creation_input_tokens`. The array that holds them is `usage.iterations`.